The workspace with zero data retention (ZDR) is one of two that a platform on the Claude API maintains when its customers (end customers) apply to Anthropic for ZDR on Covered Models; the other has 30-day retention. An end customer's requests go through the ZDR workspace once the `data_retention_exemption` status on their user profile reads `active`. ZDR applies only after the platform has moved that traffic, and the platform should say so to the end customer.